**A teammate wants to wipe the failed `mcp-tunnel-setup` Job first and debug afterward. This is the Claude Enterprise MCP tunnel, deployed with Argo CD. Does the order matter?**

It does, because the Job's log is deleted along with the Job. Read the log and correct the setup error that it shows before you clean up:

```bash
kubectl -n mcp-tunnel logs job/mcp-tunnel-setup
```

Once the error is corrected, clear the failed sync by removing the Job and the other objects that the sync left behind:

```bash
kubectl delete job,sa,role,rolebinding,netpol -n mcp-tunnel \
  --field-selector metadata.name=mcp-tunnel-setup
```

An object that stays after this needs its `argocd.argoproj.io/hook-finalizer` finalizer removed, which you can do with `kubectl edit`. If your install uses a name other than `mcp-tunnel`, put that name in each command instead.